**Slack conversations with Claude Tag: retrievable?**

*Compliance API. Checked local sessions, found nothing.*

Claude Tag sessions started in Slack belong to the other family, the remote session endpoints. Those endpoints also return Cowork sessions that run in the cloud and sessions in the new projects experience. Use a Compliance Access Key with the `read:compliance_user_data` scope, and note that coverage of Claude Tag and the new projects experience is in beta.

Two cautions apply when you read a remote transcript. It doesn't include every message that Claude received, so treat it as incomplete on the input side. And a message with the `user` role isn't always from a person, so don't attribute each one to a human author.